**`AnthropicClientAsync` and `AnthropicOkHttpClientAsync`**

`AnthropicClientAsync` is the asynchronous Claude API client type in the Anthropic Java SDK, and `AnthropicOkHttpClientAsync` creates it. It supports the same options as the synchronous client, except that most methods return `CompletableFuture`s. In the code below, `params` is a `MessageCreateParams` holding the request.

```java
import com.anthropic.client.AnthropicClientAsync;
import com.anthropic.client.okhttp.AnthropicOkHttpClientAsync;
import com.anthropic.models.messages.Message;
import java.util.concurrent.CompletableFuture;

AnthropicClientAsync client = AnthropicOkHttpClientAsync.fromEnv();

CompletableFuture<Message> message = client.messages().create(params);
```